Writers at an indie game studio iterate on character dialogue against a stand-in server that a teammate built to return canned replies. The studio's programmer has been patching SDK internals to redirect requests there.

The Anthropic Python SDK offers two supported ways to choose the server. One is the `base_url` argument of `Anthropic(...)`. The other is the `ANTHROPIC_BASE_URL` environment variable, which leaves the code unchanged:

```bash
export ANTHROPIC_BASE_URL=http://my.test.server.example.com:8083
```

When the stand-in also sits behind a proxy, `base_url` and a custom `http_client` go in the same constructor call:

```python
from anthropic import Anthropic, DefaultHttpxClient

client = Anthropic(
    base_url="http://my.test.server.example.com:8083",
    http_client=DefaultHttpxClient(proxy="http://my.test.proxy.example.com"),
)
```

The custom client should be `DefaultHttpxClient`, which retains the SDK's default timeouts and connection limits, and never a client from the `httpx` package.